To see which settings a connected Slack workspace already stores before the first apply, a user of the beta Anthropic Terraform provider imports the workspace and then runs a plan. The import step uses `terraform import`, which the `anthropic_beta_claude_tag_slack_workspace` resource supports. In the example below, `example_beta_claude_tag_slack_workspace` is the resource's name in the address and `'<id>'` is a placeholder:

```shell
terraform import anthropic_beta_claude_tag_slack_workspace.example_beta_claude_tag_slack_workspace '<id>'
```